The Campaign Monitor plugin for Claude helps users understand their audience by showing their subscriber lists, the custom fields on those lists and the segmentation options. It can also build a segment, meaning a subset of subscribers, from a request such as "Build a segment of subscribers who haven't engaged in 90 days." The plugin first previews the segment with an estimated size, then saves it once the user approves.